Before editing the sandboxed compute configuration that one Slack channel uses in Claude Tag, an admin should consider which other channels run on it, because all of them receive the edit. Timing matters as well, since new threads are the ones that get the change. Both behaviors belong to the environment setting: changes apply to new threads, and a change to an existing environment extends to each channel running on it.